**The `version` field in a coordinator's agent list**

The `version` field (`Version` in C# and Go) on an entry in a coordinator's agent list names which version of that agent is used. In Claude Managed Agents on Amazon Bedrock (beta), an entry sent with no version moves to that agent's latest version. When you update a coordinator to name one agent's new version, keep the `version` of every other entry. Also send the coordinator's whole list of agents, because an update replaces the list.